**Choosing an individual plan for Claude Cowork: a decision guide**

Claude Cowork is Anthropic's way of handing Claude a multi-step task to carry out across chosen files and tools. It is included in three individual plans, and the choice among them depends on how much work is handed off. Volume matters because agentic tasks, in which Claude acts over many steps, use up more capacity than ordinary chat. To finish complex work, Claude coordinates several sub-agents (specialized agents that handle specific tasks) and makes multiple tool calls.

**If the tasks are quick, consider Pro.** Anthropic describes Pro as suited to jobs like organizing a folder or pulling together a short report. It costs $20 when billed monthly, or $17 per month with the annual subscription discount, which is billed as $200 up front. Anthropic warns that Cowork consumes limits faster than Chat and suggests that heavy users consider upgrading.

**If Cowork is used every day on longer work, consider Max.** The Max plan costs $100 per month and includes Cowork. Anthropic positions it for everyday use on tasks that are longer and more complex.

**If work is handed off all day, consider Ultra.** At $200 per month, Ultra includes even more Cowork, and Anthropic says it is best for power users who delegate work throughout the day.

Three conditions hold for all of these plans. Usage limits apply, the listed prices do not include applicable tax, and Anthropic may change prices and plans at its discretion.